Two things must be present before the Kotlin tutorial client for the Model Context Protocol (MCP) connects to anything: a server path given as an argument, and a non-blank `ANTHROPIC_API_KEY` environment variable. A missing argument fails with `Usage: java -jar <path> <path_to_server_script>`, and a missing key fails with `ANTHROPIC_API_KEY environment variable is not set`. Both are `require` checks at the top of `main`, which is declared as `fun main(args: Array<String>) = runBlocking { ... }` and gets the key from `System.getenv`. The function finishes by connecting to the first argument and opening the chat:

```kotlin
val client = MCPClient(apiKey)
client.use {
    client.connectToServer(args.first())
    client.chatLoop()
}
```